Landscaping firms buy a garden-plan generator from Oluwaseun's company, which calls Claude on Amazon Bedrock. So far he has written each firm's name into his own logs, but the requests themselves say nothing about which firm they serve.

User profiles attribute a request to an end customer through an ID. On Amazon Bedrock, the setup has three parts:

1. **Create the profiles** in an organization on the Claude API, or on Claude Platform on AWS instead.
2. **Link each AWS account** that will send user profile IDs to the organization that creates the profiles.
3. **Send the ID in the request body**, on requests that can carry it.

On the third part, Bedrock doesn't read the `anthropic-user-profile-id` header, so a header alone attributes nothing. The ID should be left out of Claude Opus 4.1 requests and batch inference jobs, and those requests stay unattributed.